IT staff and admins who want to know what a team accomplishes with Claude, and how much is spent on that work, have a feature built for the question. It is called smart reports, and Anthropic announced its general availability for Claude Enterprise in the Claude changelog, under the headline "Smart reports show what a team gets done with Claude and what it costs". The changelog lists it for IT and admins on Enterprise accounts.